Helen coordinates volunteers at a food bank, and she once wrote a short how-to sheet for the people who help her draft emails with Claude. A new volunteer calls to say that step two, which tells her to click a certain word in the left-hand menu, makes no sense, because that word isn't there.

The sheet says "Customize," and that label has changed. When Claude's single Plugins page was introduced, the Customize item in Claude's sidebar became Plugins. The new name matches the page, which replaced the separate Skills, Connectors, and Plugins tabs. Helen's fix is to change step two so that it tells volunteers to select Plugins in the sidebar. Any later step that names the Skills tab or the Connectors tab should point to the Plugins page as well.